**Who belongs on the change notice?**

A hotel group's IT lead is drafting an email that announces the end of Claude activity recording for the whole company. The group is a Claude Enterprise tenant: one parent organization, which centralizes identity, with linked organizations beneath it. The booking-engine team's linked Claude Console organization has Enterprise Frontier Safeguards.

That team needs different wording. Turning off the Compliance API for a parent organization leaves it on for linked Claude Console organizations with Enterprise Frontier Safeguards.

The notice should state the limits that apply while the parent's Compliance API is off. The team needs a credential restricted to its own organization, and only the Activity Feed (`GET /v1/compliance/activities`), transparency log, Safety Cases and Safety Notices, and flagged message endpoints work. Other endpoints return an error. Activities belonging to the parent, such as members' sign-ins and group changes, aren't recorded.